Board-game rules get tangled when three cards trigger at once, and a rules-referee app for game cafés sometimes needs Claude to sort out the order before ruling. The developer wants that working-out to happen first, and she wants control over whether players see it.

Thinking on Claude Platform fits both wishes. Claude reasons through the problem before it answers, and the developer chooses how much of that reasoning she sees. She sets it up with the `thinking` field in the Claude API request, and the reasoning comes back in `thinking` blocks, apart from the `text` block with the ruling.

With adaptive thinking, Claude thinks when the request calls for it, so a simple question can return no `thinking` block. Extended thinking is deprecated. The feature is stable on models including `claude-opus-5-6`, `claude-sonnet-5-6` and `claude-haiku-5-5`. Thinking tokens are billed, which the app's pricing should reflect.